**Charges while an organization policy is only observing**

Trying out shared Claude Approvals rules with `mode: observe` isn't necessarily free. Runs can be billed in each repository that an organization rule matches, and a pattern such as `"org:**"` matches every file of every repository. The rules that carry this cost, whether observed or enforced, are the ones that use Code Review or a custom classifier.